`EnvironmentWorker`, the SDK worker for self-hosted Claude Managed Agents sandboxes, has two options that govern memory stores (beta): `memory_sync_interval` and `memory_sync_deletions`, as Python spells them. The first sets the shortest gap between syncs, and the second decides whether local deletions reach the store. Pass them at whatever place your code constructs the worker, a webhook handler included. The `ant` CLI worker always runs with the default values.